**Annotated listing: what each line does in an Entra ID call to Claude Opus 5.6 on Microsoft Foundry (Python)**

```python
from anthropic import AnthropicFoundry
from azure.identity import DefaultAzureCredential, get_bearer_token_provider

token_provider = get_bearer_token_provider(
    DefaultAzureCredential(), "https://ai.azure.com/.default"
)

client = AnthropicFoundry(
    resource="example-resource",
    azure_ad_token_provider=token_provider,
)

message = client.messages.create(
    model="claude-opus-5-6",
    max_tokens=1024,
    messages=[{"role": "user", "content": "Hello!"}],
)
print(message.content)
```

**The imports.** `AnthropicFoundry` is the Foundry client in Anthropic's Python SDK. The credential and the token helper come from `azure.identity`.

**The token provider.** `get_bearer_token_provider` takes `DefaultAzureCredential()` and the string `"https://ai.azure.com/.default"`, and the result supplies Microsoft Entra ID tokens. This covers the second of three setup steps, obtaining an access token. The first step happens outside the code: Entra ID authentication must be enabled for the Foundry resource. The third step is to present the token, which at the HTTP level means the `Authorization: Bearer {TOKEN}` header.

**The client.** `resource` takes your own resource name in place of `example-resource`. The provider goes in `azure_ad_token_provider`, and no API key appears. Entra ID is the method to pick when you want Azure role-based access control (RBAC) to manage access and want to integrate with your organization's identity management.

**The `model` argument.** On Foundry this is a deployment name. The string `claude-opus-5-6` works because deployment names default to the model ID. If you gave the deployment a custom name in the Foundry portal, for example to keep a separate configuration, version, or rate limit, pass that name instead.

**A condition that the code does not show.** Claude Opus 5.6 is one of the Covered Models, which require 30-day data retention unless you qualify to use them with zero data retention. Your account team can tell you whether you qualify.